**Any tips for writing the logic inside a listener handler so it doesn't slow things down or fire on the wrong emails?**

The Claude Agent SDK email-agent demo gives four practices for the `handler` function of a listener, the TypeScript script that reacts to events such as incoming email. Filter early and return as soon as an email doesn't match, which avoids unnecessary work:

```typescript
if (!email.from.includes("boss@company.com")) return;
```

Make filters precise so that the listener doesn't produce false positives. Keep handler logic fast, under 1 second. Finally, test handlers thoroughly, paying the most attention to the filtering logic, because that code decides which emails the listener acts on.